**What happens to a held message in a `claude -p` session?**

*Nobody is there to click Approve on my headless Claude Code worker. If a message from another session needs approval, does it hang forever?*

No, by default it waits five minutes. A `claude -p` session has no way to display the approval dialog for cross-session messages. When the inbound default holds a message (the rule Claude Code applies from the two sessions' permission modes when no `crossSessionInbound` value is in effect), the message is kept until the `dialogExpiry` deadline, the same one the dialog uses.

Two outcomes are possible. If a permission mode change or a settings change allows the message before the deadline, Claude Code delivers it. Once the deadline passes, Claude Code drops the message and tells the sender it expired, provided it can reach that sender.